The HTTP service wrapping a Claude support chatbot could take the user input and return the Assistant response, Claude's reply, in its entirety. Three characteristics are possible for it. Server-Sent Events (SSE) stream responses from server to client in real time. Caching can improve response times and reduce unnecessary API calls. Context retention maintains the conversation's context when a user navigates away and returns. All of these describe what the service could do, leaving the design to the developer.